**How do OAuth sign-ins for Claude Tag credentials show up in the Activity Feed?**

It depends on the credential's type. For an `oauth2_authorization_code` credential, both a sign-in and an automatic renewal record `ccr_agent_proxy_credential_rotated`. That event has no Bundle ID, and the credential's `id` doesn't change. Code that groups events by `profile_id`, the field that normally holds the Bundle's `id`, needs to handle the missing value.

An `mcp_oauth` credential behaves differently. A sign-in is recorded as the creation of one credential and the deletion of another, so expect that pair in the feed after a sign-in. The Claude Tag API is in beta and available only to Claude Enterprise organizations.